"Accessing GitHub" is the Claude Managed Agents guide to attaching repositories and rotating tokens from your client, at https://platform.claude.com/docs/en/managed-agents/github. Its requests work on a self-hosted Claude Managed Agents server as well, token rotation included. On such a server the repository is attached as a `github_repository` resource with an HTTPS URL and an access token, and its Git host must be one that the server allows.